**Deprecated and Retired dates on partner-operated platforms**

Deprecated and Retired are lifecycle terms for Claude models, defined on Anthropic's Model deprecations page. On a partner-operated platform such as Amazon Bedrock, the partner sets the lifecycle dates, and they can differ from the schedule on the Claude API. For a model like Claude Sonnet 4.5, which is marked deprecated, the current Bedrock retirement date appears on Amazon Bedrock's model lifecycle page.